`putAdditionalQueryParam` sets an undocumented query parameter on a Claude API request in the Anthropic Java SDK. It has two companions: `putAdditionalHeader` does the same for a header, and `putAdditionalBodyProperty` for a property in the request body. Together they let Java code use parts of the API that are undocumented or not yet supported by the SDK, whose types are designed around the documented API.